Kenji builds analytics tools at a game studio that does its work on Google Cloud. He already uses the `gcloud` command line and wants to set up an agent's environment with those credentials.

Google Cloud (Anthropic managed) exposes the beta Create Environment endpoint on the host `claude.googleapis.com`. The project and the workspace ID both go in the URL path, which ends in `/invoke/v1/environments`. The bearer token is an access token printed by `gcloud`:

```bash
curl https://claude.googleapis.com/v1/projects/$ANTHROPIC_GOOGLE_CLOUD_PROJECT/locations/global/workspaces/$ANTHROPIC_GOOGLE_CLOUD_WORKSPACE_ID/invoke/v1/environments \
    -H 'Content-Type: application/json' \
    -H 'anthropic-version: 2026-10-21' \
    -H 'anthropic-beta: managed-agents-2026-04-01' \
    -H "Authorization: Bearer $(gcloud auth application-default print-access-token)" \
    -d '{"name": "python-data-analysis", "config": {"type": "cloud"}}'
```

Kenji sets `ANTHROPIC_GOOGLE_CLOUD_PROJECT` and `ANTHROPIC_GOOGLE_CLOUD_WORKSPACE_ID` before running it. The location segment of the path is `locations/global`, and the shell runs `gcloud auth application-default print-access-token` to fill in the `Authorization` header of the POST.